**All flagged message reads return 404 on Claude Platform**

When each request to read a flagged message through the Safety Cases API comes back as 404 on Claude Platform, look at the type of credential being sent. These reads take an access token for flagged messages, and a Developer API key produces exactly this error. Switch to the token, and clear any other credentials from the environment variables `ANTHROPIC_AUTH_TOKEN` and `ANTHROPIC_API_KEY` by unsetting them.